**The Common Room contact-actions skill: purpose and starting context**

Contact-actions is one of the skills in the partner-built Common Room plugin, kept in the anthropics/knowledge-work-plugins repository on GitHub. It works on a set of contacts, which may be named individuals, a segment, a filter, or everyone showing a particular signal. The skill builds that audience, cleans it and previews it. It then enrolls the contacts in a sequence or Salesforce campaign, adds them to a call list, or exports them to the CRM, and it reports an outcome for each contact. It can also check how earlier runs went.

By its own account, the skill's value lies in the audience, meaning who qualifies and who must be left out, and in matching the action to the signal. The action itself is a single step, and each run closes with results per contact. A neighboring skill, compose-outreach, handles one to ten named contacts who need personalized messages by drafting first and enrolling afterward.

Work begins with the `Me` object, which Claude is told to fetch for the user's segments. The audience defaults to "My Segments" unless the seller asks for something wider.

The same object supplies company context, the skill's term for what the user's company sells and who it sells to (its ICP). This context is loaded only when a step depends on fit, ICP or positioning, and not for plain lookups. `Me.company` provides the company's name, domains and a summary. When it is empty, Claude is instructed to look the company up as an Organization and then to search the web. If neither helps, it asks the user, once per session.